**Number of cache breakpoints in a Claude request**

Cache breakpoints, the `cache_control` markers used by Claude's prompt caching, are limited to four in total in a request. They can be placed on tool definitions, on the system prompt and on blocks in messages. Each one caches everything up to its position, in the order tools, system prompt, messages. Being able to choose these positions gives a developer fine-grained control over what gets cached, based on which parts of the application's requests change.